`linkedin-ads` is the LinkedIn component of the Social Ads by OG plugin in the Claude marketplace, described as "LinkedIn Ads with Opus Growth". Its listed coverage includes campaign groups, campaigns (ad sets), Company Page posts and dark posts, sponsored content and text ads. It also covers targeting by job title, function, seniority, industry and company.